**Q: We're on a mainframe and can't run a real build locally. Has our code-modernization preflight failed?**

No. The plugin's `modernize-preflight` command distinguishes a failed smoke test from an impossible one. When Level 2, building one whole small project, can't be done because there is no build system or the mainframe stack has no local runtime, that is treated as a fact and not a failure. Equivalence checking then falls back to recorded traces.

A smoke test that runs and fails is different, and the command calls it its most valuable output. Claude is told to report the actual error and diagnose it, for example a missing copybook or include path, a missing dialect flag, or a dependency the standard feed cannot resolve.